**Exiting idle SDK mode and setting a budget flag in Claude Code**

Scripts and automated workflows that run Claude Code in SDK mode gained an automatic exit on November 6, 2025. Once a specified idle duration passes, SDK mode ends; version 2.0.35 delivered this through the environment variable `CLAUDE_CODE_EXIT_AFTER_STOP_DELAY`. The SDK had received a maximum budget flag ten days earlier, on October 27, 2025, when version 2.0.28 added `--max-budget-usd`.